**What is Orla Finance Ai Recipes, and do I need to hook up my accounting to use it?**

No connection is required to get started. Orla Finance Ai Recipes is a plugin listed on the Claude marketplace that packages finance recipes as skills, each one a ready-made procedure for a single finance job, such as checking supplier bills against a contract or sorting out which bills are due this week. The listing describes two ways a skill gets its data. Every skill works on a file that you attach. If the Orla plugin is connected, the skills work on live books.